**My loop exits as soon as it sees a text block, and it quits too early**

*I figured text means that Claude has answered. But my Python agent on `claude-opus-5-6` exits with "I'll check the supplier" and never checks.*

Text is the wrong signal, since a response can hold a short note and a tool call together. Test `response.stop_reason` instead. On the Claude API, `"tool_use"` means that calls are waiting to run; your loop ends on any other value.

```python
while True:
    response = send()  # calls client.messages.create
    messages.append({"role": "assistant", "content": response.content})
    if response.stop_reason != "tool_use":
        break
    # run the calls, append the results
```

This is the order in Anthropic's inventory agent. The append sits above the check, so the final response also lands in `messages`, along with the intermediate ones.